**I downloaded the zip for one of our organization's own plugins and expected an entry in the Compliance API activity feed. Nothing showed up. Bug?**

That is expected behavior. Downloads of organization-owned plugins through the Download Plugin Version Archive endpoint, part of Anthropic's Plugins API for Claude Enterprise organizations, are not recorded on the Compliance API activity feed. Only downloads of plugins from members' personal plugin marketplaces can appear there, as `claude_plugin_archive_accessed` events. Those personal-marketplace records have limits too: they are made only while activity events are captured for the plugin's organization, and they are not guaranteed even when capture is on.